`ANTHROPIC_API_KEY` or a secrets manager entry is usually where a Claude API integration reads its key, so that is where you swap a legacy workspace key for its personal or service account replacement. If the new key is scoped to the organization, each Claude API request must also name a workspace in the `anthropic-workspace-id` header. The Python SDK can set that header once for a client:

```python
workspace_client = Anthropic(
    default_headers={"anthropic-workspace-id": "wrkspc_01AbCdEfGhJkLmNpQrStUvWx"},
)
```

A key scoped to one workspace can leave the header out.